Claude Platform on AWS offers only these Admin API endpoints:

* Workspaces: create, get, list, update, and archive on `/v1/organizations/workspaces`.
* External keys for customer-managed encryption keys (CMEK): register, get, list, update, and delete on `/v1/organizations/external_keys`. Attaching a key to a workspace validates it.
* Telemetry destinations.
* Compliance settings: get and update on `/v1/organizations/compliance_settings`, to read and change the Compliance API setting.
* The beta Usage and Cost Analytics API: `/v1/organizations/analytics/usage` and `/v1/organizations/analytics/cost`.